**Q: I put my API key in `.env` for the assistant-ui Managed Agents quickstart. That should cover `ant apply` too, shouldn't it?**

No, because `ant apply` does not read `.env`. That file serves only the app. If you authenticate with an API key, you need it in two places: export `ANTHROPIC_API_KEY` in your shell, and also put it in `.env`, which you create with:

```bash
cp .env.example .env
```

The alternative in this anthropics/claude-quickstarts project is a single login:

```bash
ant auth login
```

You run that once, and the SDK and the `ant` CLI share the resulting login, so both the app and the provisioning command are covered.